**Latency as the third constraint on a Claude workload**

Every workload on the Claude API balances three things: the quality of the output, what it costs, and how long it takes. Most Claude Cookbook notebooks deal with quality, and the cost optimization cookbook deals with spend. The notebook "Latency Optimization on the Claude API", published November 2, 2026, takes the third. It tests each of the API's latency levers on a real eval in order to find the fastest agent configuration that still meets an accuracy bar.

Speed matters for three distinct reasons. A product may run in real time, as a call center voice agent does. Another process may depend on the answer arriving before a deadline, as when a fraud check must clear before payment authorization times out. Or the result may be worth less with each passing moment, as with an earnings call summary that traders need before the market reacts.

Three measurements describe latency:

- **Time to first token (TTFT)** is the wait before any response from the model is visible.
- **Time to last token (TTLT)** is the wait before the entire final response has arrived.
- **Output tokens per second (OTPS)** is the rate of generation between those two moments.

The notebook aims to improve all three, but it does not start by tuning. A fast agent is relatively easy to build, while a fast agent that keeps its desired behavior is harder. For that reason the first step is an eval, a set of graded tasks, that measures latency and fixes a quality bar. Later changes are hillclimbed against that bar, meaning the configuration is improved step by step while its quality is checked.